A recipe site running on PHP uses Claude to convert blog posts into recipe records. An empty ingredient list breaks the page template, and the editor would also like every recipe to have at least three ingredients.

Claude's structured outputs feature makes responses follow a JSON schema, and the Anthropic PHP SDK adds rules to that schema through the `#[Constrained]` attribute. Its `minItems` argument is an API-enforced constraint, sent in the schema, but only for the values 0 or 1. That covers the first requirement:

```php
#[Constrained(itemClass: Ingredient::class, minItems: 1)]
public array $ingredients;
```

`Ingredient` here is the developer's own class implementing `StructuredOutputModel`, and the value 1 rules out an empty list. The editor's three-ingredient wish falls outside the enforced range, since 3 is neither 0 nor 1. The developer can keep `minItems: 1` and count the entries in application code to apply that stricter rule.